**Caching a Claude research assistant that has tools, documents and a long chat**

Consider a research assistant on the Claude Messages API that searches a knowledge base with several tools, loads large retrieved documents and holds lengthy conversations. It combines the workloads that gain from caching a prompt in pieces: large RAG (retrieval-augmented generation) context, multi-tool agents, long-running dialogue, and prompt parts that need independent optimization. The fitting technique is prompt caching with all four breakpoints. One `cache_control` goes on the last tool definition, one on the static instructions, one on the RAG context, and one on the final user message.